**My `~/.zshrc` is symlinked into a dotfiles repo, and my coworker uses Nushell. Neither of us got `claude` on PATH after installing Claude Code. Coincidence?**

No, both setups are known cases. On macOS or Linux, the Claude Code installer leaves PATH unchanged when your shell's startup file, such as `~/.zshrc`, is a symlink. It also leaves PATH alone when the shell isn't Zsh, Bash, or fish, which covers Nushell.

Each of you needs to add `~/.local/bin` yourself. For Zsh:

```bash
printf '\nexport PATH="$HOME/.local/bin:$PATH"\n' >> ~/.zshrc
source ~/.zshrc
```

Your coworker should add `~/.local/bin` to PATH using Nushell's own configuration syntax and then restart the terminal. Both of you can verify the result with `claude --version`.